At 15:02 UTC, the hour that ended at 15:00 is more than 1 minute old, so it meets the minimum age for an upper bound on Claude Platform's Compliance API. In cURL, `-G` with `--data-urlencode` places the bounds and page size in the query string:

```bash
curl --fail-with-body -sS -G \
  "https://api.anthropic.com/v1/compliance/activities" \
  -H "x-api-key: $ANTHROPIC_COMPLIANCE_ACCESS_KEY" \
  -H "anthropic-version: 2026-10-21" \
  --data-urlencode "created_at.gte=2026-04-20T14:00:00Z" \
  --data-urlencode "created_at.lt=2026-04-20T15:00:00Z" \
  --data-urlencode "limit=5000"
```

The 1-minute margin lets activities in the range become queryable first, though Security posture activities may need longer. This approach to the Activity Feed is called window polling.